**An MCP server we connect to updated its tools overnight. We changed nothing in our requests, so is our Claude Fable 5.2 thinking history safe?**

Not necessarily. The prefix check normally compares the `system`, `tools`, and messages you sent with what each thinking block's `signature` recorded. Two inputs are handled differently: for a file sent by URL, and on the Claude API for an MCP tool list, the API compares the content it fetched.

A tool list that comes back different is therefore a change, even though your request is the same, and the thinking after it becomes invalid. This is why append-only code that uses the MCP connector must also pin each server's tool list. The rule applies to all models with preserved thinking.